Sometimes the platform's own setup needs inspecting when a customer who applied to Anthropic for zero data retention (ZDR) lacks an `active` status on their Claude API user profile. Was the profile created with `access_type` set to `application`? Have the Platform Zero Data Retention terms been accepted? Four requirements need confirming as well: an admin able to accept those terms, an organization on the Claude API that is set to **Customer use** and has no HIPAA readiness, Anthropic's approval of the platform's company for Enterprise Frontier Safeguards, and a Legacy ZDR arrangement.